Why create a new workspace with no key when you intend it to share an existing one? On Claude Platform on AWS, a key policy can name workspaces by compartment ID or ARN, and a workspace gets those identifiers at creation, so there is nothing to list until it exists. Create it first without the key, update the AWS KMS key policy second, and attach the key last. This order applies to CMEK (customer-managed encryption keys) whenever the policy lists workspaces.